**jq with `claude -p --output-format json`**

jq is a tool that can parse the JSON response from Claude Code's non-interactive mode and extract specific fields. The filter `.result` selects Claude's text answer, with `-r` printing it as a raw string. For a run that uses `--json-schema`, the filter `.structured_output` selects the schema-shaped data.

```bash
claude -p "Summarize this project" --output-format json | jq -r '.result'

claude -p "Extract function names from auth.py" \
  --output-format json \
  --json-schema '{"type":"object","properties":{"functions":{"type":"array","items":{"type":"string"}}},"required":["functions"]}' \
| jq '.structured_output'
```